An edited conversation that passes without error on Claude Fable 5.1 proves little, because edited history might or might not draw a 400 and the edit invalidates thinking blocks regardless. Enforcement scope is set per model. Bedrock accounts and Vertex projects that first used Claude there on or after August 31, 2026 get the 400, while for older ones it may or may not occur. Opt-in controls are in beta on Vertex, Bedrock, Claude Platform on AWS and the Claude API (Foundry unconfirmed). The behavior is called "preserved thinking".